`/ip-legal:fto-triage` is a skill in the ip-legal plugin of Anthropic's claude-for-legal repository that gives a structured first look at patents that might block a product, process or feature. Its list of things it does not do begins with issuing a freedom-to-operate (FTO) opinion, followed by the single word "Ever." The skill describes this rule as "the loudest guardrail in the plugin," and it never concludes that a product is clear to launch.